# Troubleshooting Research in Claude

Research is the feature in which Claude runs multiple searches across the web and connected internal sources to answer a question. It is offered on paid plans (Pro, Max, Team, or Enterprise) in Claude on the web, Claude Desktop, and Claude Mobile.

**First checks**

Confirm that web search is on, since Research cannot function while it is off. Then confirm that Research itself is enabled. You enable it by clicking the "+" button at the bottom left of the chat interface and choosing "Research," after which a blue indicator shows at the bottom of the chat window. A click on that indicator disables Research, so click it only when you want the feature off.

**Symptom: Research is enabled, but Claude doesn't seem to be researching**

Steer Claude by naming the tool in your prompt. Begin with the following words and finish the sentence with your task:

```
Claude, please use the research tool to…
```

**Symptom: Research and the Google integrations are on, but Claude isn't drawing on internal documentation**

Tell Claude where to look. Use this prompt and replace the bracketed part with the name of the place that holds the information:

```
Pull relevant context from [relevant internal knowledge source].
```

The two prompts address different problems. The first gets Claude to use Research at all, and the second points it at the internal material that it is missing.